# On-call handoff: recurring duties for a platform running EFS on Amazon Bedrock

You are taking over operations for Enterprise Frontier Safeguards (EFS), which keeps retained prompts and responses in customer-controlled storage. Our company serves Claude to end customers through Amazon Bedrock, and each EFS end customer has a Bedrock project with a bucket and KMS key saved on it.

**Watch `review-cases/`.** Automated review writes a Case file under that prefix when it finds possible misuse. This is a Safety Case, and it lists the flagged transcripts. Reading them and investigating falls to whoever holds the bucket, so first establish whether that is us or the end customer.

**Confirm that an answer was filed.** The bucket holder has 7 calendar days from the Case's arrival to save `review-responses/CASE_ID.json`, where `CASE_ID` is the Case's ID. The file may contain only `schema_version`, `case_id`, `submitted_at`, `determination`, `policy_categories` and `verdicts`. Adding any other field causes the response to be dropped.

**Stay reachable.** When an end customer's Cases go unanswered and Anthropic can't contact the platform, that end customer might lose access to the models that EFS covers. Requests to get access back go to our Anthropic account team.

**Treat storage outages as urgent.** An unavailable key or bucket has to be accessible again within 24 hours. Beyond that window, the end customers relying on that bucket and key can lose access to the EFS-covered models, so a shared bucket puts all of its users at risk together.

**Keep eligibility current.** Track the approval status of each end customer. When a new one is onboarded during your shift, use Anthropic's newest eligibility list rather than a copy downloaded for an earlier customer.